**Q: I figured a 403 means nothing changed. Is that true for api_key_requester_unconfirmed?**

Only for some operations. The Claude API returns `api_key_requester_unconfirmed` (HTTP 403) when it cannot confirm that a request came from your organization and refuses a change to an API key. The resulting state depends on what you were doing:

- Updating an API key: the key did not change.
- Archiving a service account: the account is archived, but some of its API keys are not.
- Removing a user: they are still a member, but they may be signed out and some of their API keys may be turned off.

Sending the same request again is safe. If the error continues, give Anthropic support the response's `request_id`.